Enforcement questions go only to the IP areas where the user actually enforces rights. Someone who does trademark enforcement alongside patent prosecution and open source work is asked about trademark alone. Someone whose work is open source compliance and patent prosecution, with neither trademarks nor assertion, is asked nothing on the topic. This is how Claude is instructed to handle Part 4, the enforcement posture part, by the cold-start-interview skill that onboards users of ip-legal, a plugin in Anthropic's claude-for-legal GitHub repository.